A client tells Beatriz, a customer success manager at a security consultancy platform, that Anthropic already approved them. Her console still shows their status as waiting, and she needs to explain why.

The console shows `programs.cyber.status` from the Claude API's beta `BetaUserProfile`, the client's standing in the Cyber Verification Program. When nothing is `active`, `pending` has two possible meanings. An application or enrollment may be under review, or what Anthropic approved may not yet apply to this profile. The second meaning fits the client's account of events. The value `rejected` means that the application or enrollment was declined.

Beatriz should make sure the console retrieves the individual profile, since list and update responses can show a status other than `active` for a profile that is active. `programs` is absent under `user-profiles-2026-09-04` and earlier beta headers.